An athlete's height, weight, goal and dietary restrictions can be handed to Claude with a bare question and four placeholders filled from `prompt_inputs`:

```
What should this person eat?

- Height: {prompt_inputs["height"]}
- Weight: {prompt_inputs["weight"]}
- Goal: {prompt_inputs["goal"]}
- Dietary restrictions: {prompt_inputs["restrictions"]}
```

The aim is a meal plan covering one day, and the wording is kept basic on purpose so that it can serve as a baseline to improve from. This is the initial prompt of the athlete meal-planning example that Claude Academy's course Claude with Google Cloud's Vertex AI uses to demonstrate prompt engineering.